The admin panel of a pet adoption site is getting a small diagnostics box that should display the HTTP status and headers of the latest Claude API call. Its developer has a `Message` object in hand and sees no obvious way to get at either.

Standard methods in the Anthropic C# SDK deserialize the response into a C# class. To reach the status code, the headers or the raw body, prefix the method call with `WithRawResponse`:

```csharp
AnthropicClient client = new();

MessageCreateParams parameters = new()
{
    MaxTokens = 1024,
    Messages = [new UserMessageParam { Content = "Describe a friendly beagle." }],
    Model = Model.ClaudeOpus5_6,
};

var response = await client.WithRawResponse.Messages.Create(parameters);
var statusCode = response.StatusCode;
var headers = response.Headers;
```

The request parameters stay as they were. The prefix works for any HTTP method call, and it can be placed on a client, as shown here, or on a service.